After swapping in his own illustrated background, a UI designer named Tobias found that the animation in his Claude Code mod no longer ran in the Desktop app's Code tab. Only the picture showed. His backdrop is a `Shader` element (Claude Code v2.1.326 or later) drawn over an `Svg`, and some `Svg` content, such as a lighting filter or `feTile`, blocks shaders.

He can test for this by temporarily using the plain rectangle `STILL` from the `glow` example mod as the `Svg` source:

```javascript
const STILL =
  '<svg xmlns="http://www.w3.org/2000/svg"' +
  ' viewBox="0 0 1 1" preserveAspectRatio="none">' +
  '<rect width="1" height="1" fill="#1a3a9c"/>' +
  '</svg>'

Svg({ source: STILL, alt: 'A dark blue background' })
```

If the shader runs over `STILL`, his artwork was the cause. Tobias then restores his own source without the content that blocks it.